Mei, a content marketer, has never written a line of code and assumes that instructing an AI tool requires a special technical style. She has been staring at an empty document, unsure how to phrase what she wants.

Anthropic field marketer Adam Ward recommends writing instructions for Claude Code in plain language. In his words: "Brief Claude the way you'd brief a new colleague and Claude will do the rest."

His weekly sales digest shows what this looks like. He began by outlining the goal, a weekly Slack message to each rep on what is happening in marketing and how it would help their customers. He then wrote a fake weekly update as a template. One later instruction reads something like, "Look at the column with the event URL."

Mei can do the same: state the goal, supply a sample, and explain it as she would to a new hire.